Before her wealth management firm signs with any new supplier, a procurement analyst has to assemble paperwork for its review and compare what each plan includes. For Claude for Financial Advisors, Anthropic put both matters on the announced agenda of its webinar of October 20, 2026, titled "Claude for Financial Advisors: Your Cowork Security and Compliance Questions, Answered." The session was to cover how protections differ by plan and what documentation is available for a firm's vendor diligence review, meaning its examination of a supplier. A separate item, of interest to the colleague who oversees advisors' work, was "What audit, logging and supervision options are available today." The word "today" ties that item to the options existing at the time of the webinar.